`AWS_BEARER_TOKEN_BEDROCK` is the environment variable that supplies a bearer token to Anthropic's client SDK when calling Claude in Amazon Bedrock on the `bedrock-mantle` endpoint. A bearer token, or Amazon Bedrock API key in AWS terms, allows calls without signing requests with AWS credentials.

```bash
export AWS_BEARER_TOKEN_BEDROCK="<token>"
```